Five is the number of members that come included by default with a Claude Team plan, and a sixth person would take an additional seat. The same figure sets the limit after cancellation: an organization with fewer than five current members can still add people, up to five, until the billing cycle ends, while other membership changes call for resubscribing.